**How to scope an expansion to Claude Models on Google Cloud (Anthropic managed)**

A travel-itinerary company plans to serve part of its traffic through Google Cloud. Before estimating the work, its engineers answer four questions in order.

1. **Can the product run there?** The client for this route is `AnthropicGoogleCloud`. Open `https://platform.claude.com/docs/en/build-with-claude/claude-models-on-google-cloud/anthropic-managed.md`, find the client for your SDK language, and note the credentials and settings that it takes. Some features are unsupported on this route, so compare that list with what the product uses.

2. **Do User Profiles come into it?** Start at `https://platform.claude.com/docs/en/manage-claude/user-profiles.md` and follow the link for the question at hand. Whether you need profiles is answered in `how-user-profiles-work`, and the rules for each cloud platform are in `platforms`. Code is split in two: `attribute-requests` shows each SDK creating profiles and attributing requests, while `manage-profiles` shows updates and deletion. Customer eligibility for zero data retention is the subject of `check-eligibility`.

3. **Which credentials does reporting take?** The Usage and Cost Analytics API documents credentials by organization type and by platform. Read that part of `https://platform.claude.com/docs/en/manage-claude/usage-cost-analytics-api.md` again for the new platform instead of assuming that the current arrangement carries over. If reporting scripts still read the legacy reports, use the migration table to plan their move.

4. **What can a report ask for?** The usage and cost endpoints use a beta header and accept dimensions and filters. Date ranges and time buckets (the intervals into which results are grouped) have limits, and data freshness is documented. Check each planned report against all three.